**A ladder of ownership for Claude agents**

One way to sort the options for running a Claude agent is to ask which parts end up in your hands. The first rung uses the Messages API. The other three use Claude Managed Agents, which is in beta.

**Rung 1: you write the loop.** The Messages API offers direct model prompting. You build the agent loop, meaning the logic that alternates between model calls and tool execution, and you gain fine-grained control in return.

**Rung 2: you configure, Anthropic hosts.** Managed Agents provides a pre-built, configurable harness. Each session (a running agent instance) executes in an environment, and here that environment is the Anthropic-managed cloud sandbox, a secure space with network access and preinstalled packages. Workloads that need minimal infrastructure land here, since there is no agent loop, tool execution layer, sandbox or runtime to build.

**Rung 3: you host the sandbox.** The environment can name a self-hosted sandbox in place of the cloud one. Execution then happens on infrastructure you control, which is the option for compliance or data-residency requirements.

**Rung 4: you host the service.** Self-hosted Claude Managed Agents places the entire Managed Agents service on your own infrastructure.

Data retention cuts across the Managed Agents rungs. Sessions hold state, and their transcripts persist until you delete them. For that reason Managed Agents falls outside Zero Data Retention (ZDR) eligibility. The single exception applies to self-hosted Managed Agents under Legacy ZDR, which corresponds to rung 4. Moving only the sandbox, as on rung 3, is a different option from the one that the exception names.